After moving a bike-share support bot from `client.beta().messages()` to `client.messages()`, a Java developer finds that the line reading a tool call's arguments no longer compiles. The two paths of the Claude API Java SDK differ on this point. The beta `BetaToolUseBlock` has `.input(MyInput.class)`, whereas the non-beta `ToolUseBlock` and `ServerToolUseBlock` have no `.input()` method at all.

On the non-beta blocks, the input is reached through `._input()` and then converted. A `Map` is enough for a quick lookup, and a class of the bot's own gives typed fields:

```java
record UnlockInput(String bikeId) {}

// toolUse is a ToolUseBlock
toolUse._input().convert(Map.class);
toolUse._input().convert(UnlockInput.class);
```

The target class has one condition: it is either a record, as `UnlockInput` is, or a class with `@JsonProperty` on its fields.